After a long outage review, a staff engineer asks how much of the investigation Claude really handled and how much the responder still did by hand. The weekly numbers on his dashboard do not tell him.

The On-Call Kit from Anthropic admits this gap in `eval/replay.md`. Its three weekly operational metrics are on-call health, the rubber-stamp fraction, and the "bad change escaped" counter. How well Claude triages within an incident is partly judgment ("what fraction of this investigation did the human still have to do?") and, in the document's words, "starts out as vibes."

When the engineer needs a number, the replay protocol supplies it. That protocol runs the `triage` skill on resolved incidents that the playbooks were not mined from, then grades each diagnosis in a fresh context. The three metrics are tracked every week regardless.